A legal team wants contracts checked against its playbook on a first pass. Another group wants summaries written in the company's voice, and a third wants every incident postmortem to follow the house template. All three needs call for a workflow that Claude runs the same way each time, and each one is a typical use for a Claude skill, a folder of instructions, scripts, and resources loaded when the task calls for it.